A bakery owner, Anneliese, wants a month of social posts with designed images and dreads hunting down product photos. She has Canva and a Square store. Anthropic's Small Business plugin offers two skills here.

`social-content-engine` requires only Canva for its connected path; HubSpot, Mailchimp, Notion, Shopify and Trello are optional. Without Canva it hands over a calendar, copy and briefs for posting by hand.

`canva-creator` requires both Canva and HubSpot. When Shopify or Square is connected, it reads product photos and prices from the store before asking the owner for them, which addresses Anneliese's photo problem. Its fallback takes a brief and returns a calendar, copy and asset briefs for manual design and posting. With Canva alone, she meets the gate for `social-content-engine` but would need HubSpot for the connected path of `canva-creator`.